After Tomás removed `reports.example.com` from his team's list of allowed sites, sessions kept fetching pages from it. He runs build infrastructure for a logistics firm, and the sessions sit behind a self-hosted Agent Proxy.

The proxy offers two ways to block a host. One is a request hook installed on the proxy. The other is to make sure nothing allows the host: no Claude Tag bundle (bundles decide which hosts sessions reach beyond the defaults), no directly added connector, and no directly added domain. A wildcard counts as allowing the host, so Tomás looks for an entry such as `*.example.com` in every bundle and among the directly added connectors and domains. If a broad entry has to stay for other work, the request hook is his remaining option. With either method he keeps runners under the runner egress rule, and he remembers that sessions reach some hosts with no bundle at all.